While testing his company's chat client against a partner's Model Context Protocol (MCP) server, Tomás finds a prompt list that claims to stay fresh for a below-zero amount of time. He wonders whether to reject the response or flip the sign.

```
{ prompts: [...], ttlMs: -5000 }
```

The field is `ttlMs`, the number of milliseconds a client may consider a result fresh. MCP proposal SEP-2549 (Final, created 2026-04-09) requires it to be at least 0, so the partner's server is at fault. It also tells clients how to cope: when `ttlMs` is present but is a negative integer, the client SHOULD ignore it and behave as if it were 0.

Tomás therefore treats this `prompts/list` result as immediately stale, and his client may re-fetch it each time it is needed. Protocol changes made after the SEP was finalized appear in the current MCP specification.